**I thought Claude's file creation only covered office formats. What about LaTeX?**

LaTeX is covered too. Alongside spreadsheets, documents, presentations and PDFs, Claude can generate LaTeX files, with proper formatting and equations. Two good uses are mathematical proofs and technical documentation, where equations need to be set correctly.

Ask for the format by name, for example, "Write this proof up as a LaTeX file." Naming it matters because Claude may make a document as an artifact, which you edit in Claude and export later, when no file format is given. You can keep iterating on the result with Claude and download the file when you're done.